On his first day at an insurance brokerage, Mateo is told that Claude has three ready-made routines waiting for him: one he brought himself, one from his mentor, and one the whole company uses. He tries to switch them all on the same way and gets confused.

These routines are skills, which give Claude specialized knowledge and workflows. On Team and Enterprise plans, the list in Customize > Skills has three sections:

- **Personal skills** are the ones he created or uploaded himself.
- **Shared with you** holds skills that colleagues shared with him directly. They stay off until he turns them on.
- **Organization skills** are those published to the organization or provisioned by the owner. He installs these from the directory rather than enabling them from the list.

Mateo toggles on his mentor's skill under Shared with you and installs the company's skill from the directory.